**Q: My MCP server's tool has an MCP App view, and calls from claude.ai chats arrive without the tasks extension. Did I break capability handling?**

Probably not, since this is how those calls are sent. When a tool's `tools/list` entry names an MCP App view to all clients, calls from a claude.ai chat's main conversation omit the `io.modelcontextprotocol/tasks` extension. That extension, found under `extensions` in the request's client capabilities, is what signals that your server may answer a long-running `tools/call` with a task.

For those calls, finish the work and return the tool's output directly in the `tools/call` response. Answering with a task when the request lacks the extension fails the call with the tool error `Unsupported result type 'task' for tools/call`.